**Vocabulary for ending a Claude cost-reduction search**

Teams moving a Claude-powered app to a cheaper setup at equal-or-better quality, with an eval to measure that quality, rely on a small set of terms to decide when each phase is finished. There are four stopping rules in such a search, covering prompt rounds, effort, the model×effort walk, and the search overall.

**Incumbent.** The best configuration found so far, which every new candidate has to beat.

**Noise band.** The range within which eval results vary from run to run, so that a difference inside it cannot be trusted as real. Two of the four rules use it as their yardstick: the prompt rule and the effort rule. For effort, the instruction is to stop cutting inside the noise band.

**Cell.** One pairing of a model with an effort level. An *unprobed* cell has not been run on the eval yet, so its cost is only a projection.

**Model×effort walk.** The exploration of cells in search of a cheaper one. It needs no round limit because it terminates itself. Once every unprobed cell projects at or above the incumbent's cost, and the extension trigger (the signal that would carry the walk further) is quiet, the incumbent stands as the answer. Both conditions must hold together.

**Quality-reference cell.** A declared cell that serves as the sanctioned way to buy information outside the walk. It replaces the habit of running extra cells "to be sure", which the procedure rules out.

**Joint confirm.** The closing eval run of the chosen configuration. Its pass/fail criteria, called gates, settle the overall rule.